**Questions and Answers: Models and Reasoning in the "Claude with Amazon Bedrock" Course**

**Which model do the course examples run on?**
Claude Academy's "Claude with Amazon Bedrock" course uses Claude Haiku 4.5 in its examples. Haiku is one of Claude's three model families, alongside Claude Sonnet and Claude Opus.

**Does learning on Haiku mean missing out on coding or image work?**
No. Generating text, writing code and analyzing images are core Claude capabilities found in all three families. The families are separated by their balance of intelligence, speed and cost.

**What does it mean that Claude Opus supports reasoning?**
Opus can adjust to the task in front of it. A simple request gets a quick response, and a more complex problem gets time spent thinking it through.

**Can Claude Haiku 4.5 reason as well?**
Yes, under one condition. Extended thinking, the feature that lets the model think through harder problems, has to be enabled with a token budget. Once that is done, Claude Haiku 4.5 can work through more difficult tasks.

**So how does Haiku's reasoning differ from that of Opus and Sonnet?**
The difference lies in who decides how much reasoning to apply. Haiku will not determine on its own how much a given request needs, unlike Claude Opus and Claude Sonnet. With Claude Haiku 4.5, that decision rests with the developer, who turns extended thinking on and sets the budget.